The Fulfil connector gives Claude access to the reports built into Fulfil, the ERP for growing e-commerce brands. According to the connector's Claude marketplace listing, Claude can run any built-in Fulfil report and page through long results. The sample request shown for this ability is: "Run the inventory valuation report as of month end and summarize the biggest movers."